**In which organization should the rollout key be created?**

Create it where the plugin lives. Picture an enterprise whose Claude Enterprise organizations A and B are linked, with the plugin held in B. A key from A cannot perform the Plugins API steps that set or remove installation settings in B. Either make a single key in B that can also look up groups (`read:rbac_groups`), or keep your lookup key and make another in B just for the changes. The constraint comes from `write:plugins`, whose effect is confined to the organization its key was created in.